**Q: My script crashed reading `user.email_address` on a project from the Compliance API. Doesn't every project have a creator?**

The `user` field can be null, so check it before reading inside it. In the response from `GET /v1/compliance/apps/projects` (List projects), `user` describes the project's creator with two fields, `id` (a tagged user identifier) and `email_address`:

```json
"user": {
  "id": "user_xyz456",
  "email_address": "user@example.com"
}
```

The whole object is null in two situations: the creator's account has been deleted, or the creator is no longer a member of an organization that your key may read. The project you hit falls into one of those cases, so your script needs a branch for projects that arrive without creator information.